**Marking depends on profiles, and checking comes before everything**

Eligible customers get marked only after their user profiles exist, and traffic gets separated after you know who qualifies. So the work opens with a check against Anthropic's criteria, for instance a match against Anthropic's eligibility list run on your company's own systems. Splitting eligible traffic from the rest comes next, and marking follows profile creation. That ordering makes up Claude Platform's steps for extending zero data retention (ZDR) to end customers, the customers of your product, on the models the check covers.